AES migration of an existing key isn't currently supported for Claude's customer-managed encryption keys (CMEK) in Azure Key Vault. If an RSA key is already in use for CMEK, don't add an AES version to it. Anthropic's strong recommendation of 256-bit AES applies to new keys, and RSA keys of 3072 bits or larger are also supported.